**Q: We're looking at adoption numbers from other engineering teams. How widely did Matillion's own developers take up Claude Code, and did it save them measurable time?**

Eighty percent of Matillion's developers adopted Claude Code, according to Anthropic's case study on Matillion, the data integration company. Those developers reported an average 41% reduction in the time they spent on pull requests. The 41% figure is based on Matillion's internal surveys, so it reflects what developers reported about their own work. This result concerns Matillion's in-house engineering and is separate from the gains that its customers saw with Maia, the Claude-powered assistant that Matillion offers for building data pipelines.